# Worked example: a Claude Approvals rule for payments code

A team wants three things from Claude Approvals for files under `payments/`: two approvers by default, a lighter path for small changes, and continued automatic reviews from Code Review. This rule goes in `.claude/approvals.yml`:

```yaml
  - purpose: "Payments code takes two team members, or one non-author when small."
    paths: ["payments/**"]
    advisory: [claude/code_review]
    verdict:
      claude: comments
      seats: [{ count: 2, from: acme/payments }]
    override:
      - if: "pr/diff_lines <= 20"
        verdict:
          seats: [{ count: 1, from: [acme/payments, "!pr/authors"] }]
```

**Default seats.** `seats` accepts either a number from `0` to `16` or up to eight sets. The single set here asks for two accounts, and the author can be one of the two.

**The people list.** A `from` value is a people list, written as one item or in brackets, as it is under `findings`. `acme/payments` is a team of the repository's GitHub organization, and only members with write access count. Other items include a login such as `ana-acme` (single-quoted in a condition), a bot such as `bot:dependabot` with no `[bot]` suffix, `bot:claude` for Claude's apps, and `pr/opened_by`.

**The override.** Its `if` is required, and the first true override from the top applies. Because `seats` is replaced as a whole, the two-person set disappears, while `claude: comments` stays since the override doesn't write that field. An override has to carry at least one of `verdict`, `reuse`, or `findings`. The quoted `"!pr/authors"` takes the authors away and has to sit beside an item without `!`.

**The reviews.** Listing `claude/code_review` under `advisory` in a rule that matches these files keeps Code Review's automatic reviews, which can be billed at each push. Reading it in an `if` would keep them too. A rule that names a classifier needs a `verdict` if it has an `if` or is in observe mode.